Oluwaseun builds scheduling software for dental clinics and runs everything in a Google Cloud project. He wants to give each agent session a clearer name after it has been created, and he needs the address to send that change to.

The operation is Managed Agents Update Session, a beta endpoint called with POST. On Google Cloud (Anthropic managed), its URL is:

```
https://claude.googleapis.com/v1/projects/$ANTHROPIC_GOOGLE_CLOUD_PROJECT/locations/global/workspaces/$ANTHROPIC_GOOGLE_CLOUD_WORKSPACE_ID/invoke/v1/sessions/$SESSION_ID
```

The host is `claude.googleapis.com`. He fills in three values: `$ANTHROPIC_GOOGLE_CLOUD_PROJECT` for the project, `$ANTHROPIC_GOOGLE_CLOUD_WORKSPACE_ID` for the workspace and `$SESSION_ID` for the session being updated. The segment `v1` appears twice, once right after the host and once after `/invoke`. To rename the session, he sends a JSON body with a `title` of 1 to 500 characters and includes the header `anthropic-beta: managed-agents-2026-04-01`.